**Q: Started `ant beta:worker run` expecting a long-lived worker for my self-hosted environment, but it handled one session and quit. Bug?**

That is the intended behavior. For self-hosted Claude Managed Agents (beta), the `ant` CLI has two worker commands with different jobs. `ant beta:worker run` handles one session that has already been claimed, and then it exits. It is meant to be the entrypoint of a per-session sandbox.

The command that takes work from the environment's queue is `ant beta:worker poll`. It claims work items and runs each session in process, or hands each item to your script when you add `--on-work`. With `ANTHROPIC_ENVIRONMENT_ID` and `ANTHROPIC_ENVIRONMENT_KEY` set, this serves the queue:

```bash
ant beta:worker poll
```